**Failed MCP connections on a self-hosted server**

MCP connections that fail on a self-hosted Claude Managed Agents server are not always attempted again: some failed connections aren't retried. The tools from the affected MCP server can then be missing from the session. Getting those missing MCP tools back might require starting a new session.